**Why availability figures need their denominator named**

Availability numbers built on different definitions of planned production time are not comparable. That holds between two plants, and it also holds for a single plant whose definition changed partway through its history. To make the basis visible, the report should spell out the definition in use. In Anthropic's Claude for Manufacturing plugin, `onboarding` records that definition for each site, and the `daily-production-report` skill instructs Claude to take it from the `## Plant context` block and print it in the report.